An engineer at a legal-research startup hashes each Access Transparency record from the Compliance API's Activity Feed into a spreadsheet and compares the rows by hand to spot changes. Scheduling `axt-verify run` covers recent events automatically. `axt-verify` is Anthropic's open-source verifier for the transparency log (beta), the signed, append-only record of these events.

It exits with status `1`, a verification failure, in these cases among others:

- An event inside the run's window, 7 days by default, is served differently from how an earlier run recorded it. The bytes of its log entry (leaf) changed, its index moved, or its index vanished.
- An event is still pending, meaning no published checkpoint (signed log statement) covers its index, 24 hours after the run first saw it.
- One activity `id` appears at two different indices, or twice at one index with different content, within one run or one `events FILE` input.